The Port IO plugin for Claude, which connects Port's context lake and software catalog to Claude, provides 12 tools. In the order given on its Claude marketplace listing, they are:

```
list_blueprints
list_entities
list_scorecards
list_actions
run_action
search_port_knowledge_sources
load_skill
upsert_blueprint
upsert_entity
upsert_scorecard
upsert_action
list_integrations
```

Five of the names begin with `list_` and four begin with `upsert_`.